Priya leads a small mobile team at a furniture retailer. Before a release, she wants a short list of what tends to go wrong when a Zoom virtual agent runs inside the company's Android app, so that her testers know where to look.

The Zoom plugin, a partner-built Claude plugin for planning, building and debugging Zoom integrations, has such a list. It sits in Anthropic's `knowledge-work-plugins` GitHub repository, under the virtual-agent skill:

```
partner-built/zoom-plugin/skills/virtual-agent/android/troubleshooting/common-issues.md
```

The page, titled "Android Common Issues", covers four problems:

1. A bridge callback that never fires.
2. A link that opens in the wrong context.
3. The deprecated `openURL` path.
4. A campaign that works on web but not on mobile.

Each problem comes with two short checks or recommendations, so Priya can turn the four headings into four test cases.